**A desktop agent that asks a person before each action**

Getting human approval for every call a Claude desktop agent makes takes one constructor option in the TypeScript SDK's beta computer toolset: `confirm`. A driver with `type` and `key` enabled can't be constructed without it. The prompt can name the tool through `ctx.member`:

```typescript
const desktop = new MyDesktop(display, {
  confirm: (ctx) => askUser(`Allow the "${ctx.member}" tool?`)
});
```

`MyDesktop` is your `BetaAbstractComputerToolset20260801` subclass, and `display` and `askUser` are your own code. To start the agent, call `client.beta.messages.toolRunner({ model, max_tokens, tools: [desktop], messages })` with a model such as `claude-opus-5-6`, consume its messages with `for await`, and put `await desktop.close()` in a `finally` block.